Priya builds a tutoring app for phones with one JavaScript codebase, and she wants students to join video lessons without leaving the app. Before she commits, she asks whether the meeting library she found is a fresh JavaScript implementation or something sitting on top of platform code.

The partner-built Zoom plugin in the anthropics/knowledge-work-plugins repository answers this in its React Native Meeting SDK architecture notes. According to those notes, the Zoom Meeting SDK React Native package, `@zoom/meetingsdk-react-native`, is a wrapper around Zoom's native Meeting SDKs. Underneath it sit MobileRTC on iOS and ZoomSDK on Android.

For Priya this has practical effects that the notes spell out. The wrapper's JavaScript signatures can change while the native versions evolve independently, some options belong to only one platform, and numeric error codes from native code have to be read against the platform documentation.